**A filter that misses model runs**

Dmitri filters his traces on an operation called `chat` and expects to see every model run from his support bot. Some runs are missing, and on his agent sessions the field for the model that answered is empty.

Both effects follow from how the Claude API fills in the OpenTelemetry `anthropic.model_request` span, which represents one run of a model:

* `gen_ai.operation.name` is `chat`, but it is absent when the parent is the API request's span. The parent has it instead.
* `gen_ai.request.model` is the model that the model request asks for.
* `gen_ai.response.model` is the model that ran the model request, and it appears only on spans for Messages API requests.

Filtering on the span name `anthropic.model_request` catches all runs. For Managed Agents sessions, Dmitri should chart `gen_ai.request.model`.